An output limit sized only for the visible reply can be too tight on Claude Haiku 5.5, because thinking is on by default and shares `max_tokens` with the reply. Besides leaving more room, a developer can shrink the thinking by choosing a lower effort level. Removing it entirely is possible too, with two conditions attached: effort must be `high` or lower, and the level cannot change from one turn to the next during the conversation. The setting that removes it is `thinking: {"type": "disabled"}`.